**The `secret_store` setting**

`secret_store` is a section of the settings file of a self-hosted Claude Managed Agents server. It changes where the secrets of vault credentials are kept. With the section present, the server writes the secret of each new vault credential to your secret manager, under a name prefix that you reserve for the server, and the database holds only a reference. Without the section, the default applies, and the secrets are stored in the server's database. The supported managers are AWS Secrets Manager, Google Cloud Secret Manager, Azure Key Vault and HashiCorp Vault.